**Our developers run Claude Code on their laptops. How long are transcripts of those sessions stored for the Compliance API, and can we change it?**

Anthropic's Compliance API calls these local session transcripts: records of sessions on users' machines, in apps such as Cowork and Claude Code. The default storage period is 6 years.

You can replace that default by setting a finite custom conversation retention period on the Data and privacy page under Organization settings in claude.ai. The transcripts are then stored for that period.

Two cases differ. Local sessions with zero data retention (ZDR) in effect aren't captured, and organizations with HIPAA readiness enabled have only Cowork and Claude Code local sessions captured, stored for 30 days.